**Why instructions have many sources and other settings have one**

Most settings in the Claude Tag API (beta, Claude Enterprise organizations only) resolve to a single level: a Slack channel, its workspace, or the organization's Slack defaults. The `sources` field, which channel and workspace objects always include (`Sources` in C# and Go), therefore gives each of them one answer. In a read of what applies, that answer is the level that sets the value, or `{"type": "default"}` when none does. In a read of stored values, it is the channel or workspace itself, or `null`.

Instructions work differently, because the text of every level is joined. Their source is a list of all contributing levels, broadest first, and the list is empty when no level contributes.

Code channels show how the list can grow. A code channel was started from another channel, called its parent. While that parent is a public channel in the same workspace, it stands between the code channel and the workspace and passes down two things only: instructions and the environment. If the workspace, the parent and the code channel all hold instructions, the list names them in that order.

Order is all the list reveals about the joined text, since it doesn't mark where one level's contribution ends. Isolating a level's text means reading that level's stored values, which is the default behavior of a `GET` request: with `include_inherited` left at `false`, unstored settings come back as `null`, and the instruction source can name only the channel or workspace being read. Responses to setups and updates are always of this stored kind, and they return `400` if the parameter is sent, as does any non-boolean value. The text in the Slack defaults is found in claude.ai.